`SessionStore.start` and `session_dependency`, in `examples/demo_common/sessions.py` of anthropics/commerce-agents, keep identity on the server for the reference agents. Session start binds the authenticated principal (the party the session acts for) to an unguessable session id. Later requests carry only that id, and routes read the principal from the record. No request field or tool argument names a user, merchant or operator. The reference MCP servers take the principal from their environment, whereas a production server takes it from its request.